**Q: My code has a claimed `work` object from a self-hosted Managed Agents queue. Which field is the session ID, and how do I turn it into usable tools in Python?**

The session ID is `work.data.id`. Pass it as `session_id` to `AgentToolContext`, the execution context for tool calls, along with `workdir` and your `client`:

```python
from anthropic.lib.tools.agent_toolset import (
    AgentToolContext,
    beta_agent_toolset_20260401,
)

async with AgentToolContext(
    workdir="/workspace", client=client, session_id=work.data.id
) as env:
    # skills downloaded to /workspace/skills/<name>/
    tools = beta_agent_toolset_20260401(env)
```

Inside the `async with` block, `tools` holds the standard implementations of `bash`, `read`, `write`, `edit`, `glob` and `grep`, ready to pass to `client.beta.sessions.events.tool_runner()` as `tools`. Because `workdir` is `/workspace`, each skill is downloaded to `/workspace/skills/<name>/`. Claude Managed Agents is in beta on the Claude API and Claude Platform on AWS.